Only one frontmatter field can be left out of a Claude Code plugin agent file: `tools`, an array of tool names like `["Read", "Grep"]`. A minimal agent therefore still carries four fields:

```markdown
---
name: simple-agent
description: Use this agent when [condition]. Typical triggers include [trigger 1] and [trigger 2]. See "When to invoke" in the agent body.
model: inherit
color: blue
---
```

Here `name` is lowercase with hyphens, `description` states triggers in prose, `model` accepts inherit/sonnet/opus/haiku, and `color` is a color name. The plugin-dev toolkit's agent-development skill marks these four as required.